**Q: Checking my mental model of the attack-surface-analysis skill: stage 1 looks at defaults and stage 3 looks at non-default option combinations?**

That model is accurate. In the Claude Security plugin's attack-surface-analysis pipeline, stage 1 covers what the default configuration reaches, while stage 3, the Configuration Interaction Audit, covers how non-default option combinations interact. The two stages also compose. Once the user has applied an opt-in gate from stage 1, that gate adds a new option, and the option becomes a dependency for a later run of the Configuration Interaction Audit to validate.